**Assembling an agent from ready-made parts**

With 19 pre-built tools spread over 6 categories and 6 sub-agents to choose from, a participant can put together an agent for a particular use case without writing code. The choices about what to enable, and the system prompt itself, go into a `config.py` file belonging to the exercise. These exercises are the breakouts, the second part of the Agent SDK Workshop for the Python Claude Agent SDK.